# Worked example: auditing a Claude Tag Bundle's hosts in Python

An administrator wants to know which hosts Bundle `capp_011CZkZjLP1cWxj5EtMmdgbq` lets Claude reach. A Claude Tag Bundle's domain entries each allow or block requests to named hosts, so the audit starts by listing them through the beta Claude Tag API, which is limited to Claude Enterprise organizations.

```python
client = anthropic.Anthropic()

domains = client.beta.organization.claude_tag.bundles.domains.list(
    "capp_011CZkZjLP1cWxj5EtMmdgbq"
)

for domain in domains:
    print(domain.id, domain.match.hosts)
```

The result is paginated, with the newest entry first. The loop needs no paging logic, because iterating fetches further pages automatically.

Some IDs in the output are unfamiliar to the administrator, who never created them by script. The list includes entries that were added in claude.ai. To look at one closely, the administrator passes its `apr_` ID along with the Bundle ID:

```python
domain = client.beta.organization.claude_tag.bundles.domains.retrieve(
    "apr_01Tk7mWb4XcQ9dF2yLs8Vn3e",
    bundle_id="capp_011CZkZjLP1cWxj5EtMmdgbq",
)

print(domain.match.hosts)
```

An entry is an object of type `bundle_domain`. Alongside `id` and `bundle_id` it has `action`, `read_only`, `created_at`, `updated_at`, and a `match` object holding `hosts`, `ports`, `methods`, `path_patterns`, and `condition`. The administrator reads hosts carefully, since a wildcard host matches subdomains, and notes any path patterns, which restrict an entry to some paths. Entries that are read-only go on a separate list, because the API can neither update nor delete them.

One step remains. Hosts that credentials allow don't appear among the domain entries, so the administrator also reads the Bundle's credentials.